**Q: Which plans include Claude 3D Builds, and can I use it on my iPhone? I assumed anything 3D would be desktop only.**

It isn't limited to desktop. Claude 3D Builds, the artifact type for designing physical objects, is in beta for people on Pro, Max, and Ultra plans. You get the best experience on the web or in Claude Desktop, but it also runs in Claude for iOS and Claude for Android. Apple devices have a version requirement: on an iPhone, on an iPad, or in Safari, you need iOS or Safari 26.2 or later. Check your phone's iOS version before you try it there.